**Q: Plugin skill in Claude Code: is it always both auto-loaded by Claude and runnable by the user, or can I pick?**

You can pick. A skill in a Claude Code plugin is a `SKILL.md` file under `skills/`, and there are two ways it can be triggered: Claude loads it when the skill's `description` matches the task, or the user runs it as a slash command such as `/my-plugin:review`. Whether the skill is open to Claude, to the user, or to both is controlled by the frontmatter, the block between the `---` lines at the top of `SKILL.md`. Because the setting lives in each skill's own file, that frontmatter is what you edit when you want to change who can invoke a given skill.